The homepage hostname rule about `claude` and `anthropic` applies to a live Sign in with Claude OAuth app (beta). If the hostname contains either word, only test users can sign in. Imitating one of the words has the same consequence as including it exactly. Pick a hostname for the app's homepage that neither includes nor resembles those two names.